# How to run a Python MCP server and connect it to Claude for Desktop

These steps take the finished `weather.py` from the Model Context Protocol (MCP) tutorial (Python 3.11 or higher, Python MCP SDK 2.4.0 or higher, run with `uv`) and attach it to Claude for Desktop, an MCP host.

1. End the file with code that starts the server object `mcp` over STDIO:

```python
def main():
    mcp.run(transport="stdio")


if __name__ == "__main__":
    main()
```

2. Start it with `uv run weather.py`. The server then listens for messages from MCP hosts.

3. Get Claude for Desktop from https://claude.ai/download. If the app is already installed, update it to the latest version.

4. Open `claude_desktop_config.json` in a text editor, creating the file if it is not there yet.

| Platform | Location |
|---|---|
| macOS | `~/Library/Application Support/Claude/claude_desktop_config.json` |
| Linux | `~/.config/Claude/claude_desktop_config.json` |
| Windows (PowerShell) | `$env:AppData\Claude\claude_desktop_config.json` |

5. Register the server. This is the macOS and Linux form, and the placeholder stands for the absolute path of your project folder:

```json
{
  "mcpServers": {
    "weather": {
      "command": "uv",
      "args": [
        "--directory",
        "/ABSOLUTE/PATH/TO/PARENT/FOLDER/weather",
        "run",
        "weather.py"
      ]
    }
  }
}
```

The entry tells Claude for Desktop that a server called "weather" exists and that it is launched by running `uv --directory /ABSOLUTE/PATH/TO/PARENT/FOLDER/weather run weather.py`.

6. Save the file, then restart Claude for Desktop.